An engineer at a news-tagging service wants to trace which role submitted last night's large job of article requests. She searches the AWS audit trail among control-plane changes and is looking in the wrong category.

CloudTrail puts each Claude Platform on AWS IAM action into one of two classes. Data events are high-volume, data-plane operations, and Management events are control-plane operations. Her job used `CreateBatchInference`, the action for `POST /v1/messages/batches`, which is a Data event.

The Data class includes inference, batch, model, file, skill, user profile, and usage and cost actions. It also holds the Claude Managed Agents actions other than vault and webhook actions, which CloudTrail classifies as Management events. Calls authorized by `CreateInference` or `GetFile` therefore belong with Data events too.